A training coordinator at a logistics firm, Devon, keeps a messy folder of blog links about how AI writes text, what it knows, how much it keeps in mind and how far it follows direction. His staff skim the links and never try anything themselves.

The Claude Academy course "AI Capabilities and Limitations" organizes its core into four topic sections: Next Token Prediction, Knowledge, Working Memory and Steerability. Every one of them has the same two-part shape. A lesson named after the topic comes first, and a "Try It Out" lesson follows it. The Working Memory section, for example, pairs "Working Memory" with "Try It Out: Working Memory".

Devon can replace the folder by sending staff to the course at academy.claude.com and assigning one section at a time, with both of its lessons.